Someone looking for fields to fill in on the non-external storage options of a Terraform-managed Anthropic workspace will find none listed. The schema of the `anthropic_beta_workspace` resource, part of the Anthropic Terraform provider, shows four nested attributes without any arguments of their own: `inference_data_privacy.safeguards_storage.internal`, `inference_data_privacy.safeguards_storage.none`, `inference_data_privacy.transcripts_storage.internal` and `inference_data_privacy.transcripts_storage.none`. Only the `external` option under each storage setting has an argument, `external_storage_id`.